With four customer calls tomorrow, an account executive still has to read up on each company, check where her deals stand and write up changes to her customer records. She would like help with all of it in one place. The Salesforce in Claude plugin addresses that list. Anthropic announced the plugin as new in an article dated Dec 15, 2026, titled "Bringing Salesforce into Claude". According to Anthropic, sellers can use it for four tasks: research companies, prep for calls, review pipeline, and draft CRM updates. Pipeline means the deals in progress, and CRM stands for customer relationship management. For her day, that means researching the four companies, preparing for each call, reviewing her open deals, and drafting the record updates with the Salesforce in Claude plugin.